**`Unexpected value(s)` and `capability_rejected: beta_header:`**

These are the two message forms by which an LLM gateway's `400` names a refused `anthropic-beta` value for Claude Code. The first is the API's own `Unexpected value(s)` sentence, which lists the value for the `anthropic-beta` header. The second is the token `capability_rejected: beta_header:` followed by the value. When the `400` message carries the value in either form, the gateway needs no change for Claude Code to resend the request without it, provided the retry covers that value. Most covered values need Claude Code v2.1.314 or later.